Investigation, Analytics, and Regulatory Compliance are the three capabilities that security, compliance, and legal teams can bring to bear on Claude usage through one vendor's Claude Compliance API integration. The vendor is Theta Lake, and it has a setup guide for the connection. A Claude Enterprise organization prepares by having its Primary Owner enable the Compliance API and then creating an access key; Owners can create keys, but only ones limited to their own organization.